**Blind comparison of Agent Skill versions**

Blind comparison is a way to compare two versions of an Agent Skill. Both outputs go to an LLM judge, which is not told which version produced which. The judge scores holistic qualities (organization, formatting, usability, polish) on its own rubric, free from bias about which version "should" be better. The method complements assertion grading, the PASS/FAIL check of verifiable statements, because two outputs might both pass all assertions yet differ significantly in overall quality.